While reviewing a contract dispute, a litigation paralegal notices that he recorded the wrong hearing date in the case's running record two weeks ago. He is about to open the file and overwrite the mistake.

The Litigation Counsel Plugin (litigation-legal), in Anthropic's claude-for-legal repository, asks him to leave the old line alone. Matter history in the plugin is append-only, meaning entries are added and earlier ones are not changed. Each matter's events are kept in `history.md` inside that matter's folder, `matters/[matter-slug]/`.

The plugin's README states the rule this way: "If something was wrong, note the correction as a new entry — don't edit the past." So the paralegal adds a fresh entry that notes the earlier date was wrong and gives the right one. The mistaken entry stays in `history.md`, followed by its correction.